**Otter and Claude: An Overview of the AI Meeting Assistant**

Otter is an AI Meeting Assistant, software that processes what is said in meetings and turns it into usable information. According to Anthropic's Claude Platform case study on the company, Otter pairs Claude with AI models of its own. The combination performs three jobs automatically: it summarizes discussions, identifies action items (the tasks that come out of a meeting), and extracts insights.

Otter also supports collaboration through AI-powered Chat. One form of it, called Channel Chat, gives a team a place for targeted discussion of a particular topic, where participants talk with their colleagues and with AI.

The case study gives a sense of scale. In the year before it was published, Otter announced that it had summarized over 50 million meetings, and that work was done with Otter's own model. The case study says that with Claude's help, Otter can extract more valuable insights from the millions of meetings it processes every day.

Richard Tasker, Director of Product Management at Otter, described how the product's role was changing: "Otter is no longer just a transcriber. While being a system of record for conversations is great, it's evolving into an assistant that helps you do your job better and get work done faster." A transcriber produces a written record of speech, while the assistant Tasker describes works from that record to help people with their jobs.